**Q: My hooks never fire. I'm using the Claude Agent SDK in Python, the hook config is in `.claude/settings.local.json`, and I pass `setting_sources=["project"]`. What am I missing?**

You're missing `"local"`. The `setting_sources` option in `ClaudeAgentOptions` controls which filesystem settings get loaded, and when you set it explicitly, `.claude/settings.local.json` is read only if the list includes `"local"`. Hooks, the scripts that run automatically on events such as tool calls, never load if their configuration file is skipped. The Claude Cookbook's chief of staff agent notebook, published September 12, 2025, passes both values for this reason:

```python
from claude_agent_sdk import ClaudeAgentOptions

options = ClaudeAgentOptions(
    model="claude-opus-5-5",
    cwd="chief_of_staff_agent",
    allowed_tools=["Bash", "Write", "Edit", "MultiEdit"],
    setting_sources=["project", "local"],
)
```

Since claude-agent-sdk 0.2, leaving `setting_sources` unset loads every source, including your personal `~/.claude` settings, so an explicit list gives you more control.